# Questions and Answers About Grok Build

**What does "AI software factory" refer to?**
It is the phrase that Grok Build's Claude Marketplace listing uses to pitch the product, an AI coding platform. The opening line reads: "Build your AI software factory with the platform trusted by the world's most demanding engineering organizations." The statement about trust is the listing's claim.

**Where can a team use Grok Build?**
Four places are named in the listing: desktop, mobile, Slack, and the team's current issue tracker. The feature is headed "Works where you already work, integrates with the tools you already use". Beyond those four, the listing claims that anything in a team's toolchain is something Grok Build can use.

**How does Grok Build deal with vulnerable code?**
The job goes to review agents. As the listing describes them, these agents look for vulnerabilities in every change and propose fixes. The check comes before anything reaches production, so their suggestions arrive ahead of deployment.

**Where is it sold?**
Organizations buy Grok Build through Claude Marketplace. The listing invites them to contact the team to find the right path for their organization.

**Can an Anthropic commitment pay for it?**
It can contribute when the customer is eligible. In that case, a portion of the customer's Anthropic commitment can be put toward the Grok Build purchase.